**Resumable Messages: options when no token is usable**

Resumable Messages, a Claude Platform beta, continues an unfinished turn with a resumption token. When the turn is unfinished and no usable token exists, three options remain: retry an earlier resuming request, start again, or ask Claude to continue. A response that stopped with `end_turn` or `tool_use` has separate steps of its own. If the context window is full, shorten the conversation and then start again.